**`DISABLE_PROMPT_CACHING` and `ENABLE_PROMPT_CACHING_1H` on Agent Platform**

`DISABLE_PROMPT_CACHING` and `ENABLE_PROMPT_CACHING_1H` adjust prompt caching, which Claude Code enables automatically on Google Cloud's Agent Platform (formerly Vertex AI). Setting `DISABLE_PROMPT_CACHING=1` turns caching off. Setting `ENABLE_PROMPT_CACHING_1H=1` requests a 1-hour cache TTL (time to live) in place of the 5-minute default, and cache writes with the 1-hour TTL are billed at a higher rate. You can also choose the TTL yourself, with different values for the main conversation and for the requests Claude Code makes outside it.